Two Model Context Protocol (MCP) servers on an existing Claude Managed Agents (beta) session can mean two errors at the start of every turn, one `mcp_connection_failed_error` per server, while the session carries on with none of its MCP tools. That pattern is the result of an organization admin using the Claude Console, outside Amazon Bedrock where the setting is unavailable, to turn off the MCP connector.